**Comparing two Claude models in an eval. How can I be sure the one I asked for is the one that answered?**

Use three checks from the `/claude-api build-eval` approach. First, write `model` on each `results.jsonl` row from the API response, never from your config. Second, assert on it: fail the attempt loudly if the response's `model` differs from the requested one, allowing only for documented alias-to-snapshot resolution. A silent substitution, such as a provider fallback or a capacity reroute, invalidates the comparison, and the mismatch is logged in `errors.jsonl`.

Third, don't rely on the response alone, because silent fallback may not show up in its fields at all. Where the provider exposes usage or billing records, cross-check your aggregate against them.